**Is there a full list of Compliance API Activity Feed types that belong to the user's account instead of an organization?**

There are eleven account-level types, which carry a `null` `organization_id`:

- Email link or social sign-in: `magic_link_login_succeeded`, `social_login_succeeded`
- Sign-out: `user_logged_out`
- Account deletion: `account_deleted`
- Trusted devices: `trusted_device_enrolled`, `trusted_device_credential_rotated`, `trusted_device_revoked`
- Step-up verification: `step_up_authentication_succeeded`, `step_up_authentication_failed`, `step_up_credential_enrolled`
- Personal settings changes: `claude_user_settings_updated`

The last type has an exception: an entry that has an `organization_id` belongs to that organization instead. The feed records account-level activities only for members on email domains that the parent organization has verified, and only a parent organization key returns them.